**The materiality heuristic in `/demand-draft`**

The materiality heuristic of the `/demand-draft` skill, part of the litigation-legal plugin in Anthropic's claude-for-legal repository, sets the default answer on whether a drafted demand letter should become a tracked matter. The default is yes if any one of these conditions holds:

- The demand type is `cease-desist`, `breach-cure`, `employment-separation` or `preservation`.
- The dollar value of the desired outcome is at or above the medium-severity band in the plugin's `CLAUDE.md` configuration file.
- The counterparty is a customer, competitor or frequent adversary per the landscape.

If none applies, the default is no.